**Q: What comes with the MakeBox Telegram Bot MCP plugin?**

Three components are included in MakeBox AI's plugin for connecting Telegram bots to Claude:

- **Makebox Telegram** connects to tg.makebox.ai, the site where users set up their bot and plan.
- **telegram-bot-publishing** sets up and manages a Telegram bot through MakeBox.
- **telegram-publishing-specialist** assists with authorized Telegram bot content.

The listing's descriptions of the last two both tie publication to the owner's approval. telegram-bot-publishing is to "publish only after owner approval," and telegram-publishing-specialist does its reviewing "before an owner-approved publication."